The Bird plugin in the Claude marketplace lists tools for compliance, billing and API keys alongside its messaging features. The compliance tools include `compliance_identities_list`, `compliance_requirements`, `compliance_submissions_create` and `compliance_submissions_resupply`. For billing plans it has `billing_plans_get` and `billing_plans_list`. The key tool shown in Bird's listing is `api_keys_create`.